A `404` from `GET /v1/organizations/connector_request_blocks` in the Claude API does not necessarily mean that the path is wrong. List Connector Request Blocks, a beta endpoint for Claude Enterprise organizations, answers as though it did not exist whenever its beta header is missing. Each call has to carry `anthropic-beta: ce-connectors-2026-09-16`, so that header is one thing to check on such an error.